**Q: Hi, I'm fairly new to all this. A teammate says they registered a key for signing requests in our organization. Can I confirm that somewhere, and see what kind of key it is?**

You can check the Claude Compliance API activity feed at `GET /v1/compliance/activities`. It logs `platform_signing_key_created` when a new request-signing key is registered for the organization.

```
GET /v1/compliance/activities?activity_types[]=platform_signing_key_created
```

Four fields describe the key:

- `signing_key_id`: the tagged ID of the created key.
- `algorithm`: the signing algorithm, for example `ecdsa-p256-sha256`.
- `key_backing_type`: the key's backing type, `IN_MEMORY` or `CLOUD_KMS`.
- `status`: `ACTIVE` or `PENDING`.

Read `status` with care, because it is the key's initial status at creation. The record also includes an `actor` object.